**`--oauth-debug` (MCP Inspector CLI)**

`--oauth-debug` makes the Model Context Protocol (MCP) Inspector CLI print every OAuth step to stderr while it runs. The trace covers protected-resource metadata, authorization-server metadata, client registration, the authorization URL, and the token request and response. Each request and each response gets one `[oauth]` line, so the step that broke is the last one printed. Tokens, codes, PKCE verifiers and client secrets are redacted. One limit applies: a run whose stored token is still valid sends no OAuth requests, so add `--relogin` to trace a fresh sign-in.